AirOps, a content platform for marketing teams, scores every piece of content against dozens of checks before it is published. Examples include paragraph structure, source citations, and whether the core answer appears in the first 150 words. Because of this process, the platform needed a model able to do two jobs: generate content that met those standards, and evaluate content against them ahead of publication. Anthropic's case study describes Claude as doing both on the platform.